Where do the options go when Claude needs to read webpages and PDFs in a Messages API request? They all sit in one object inside `tools`: the use limit (`max_uses`), the domain lists, the `citations` setting and the content limit (`max_content_tokens`). Adding that object is also what enables the feature. In the Python SDK it is a dictionary passed in the `tools` list, and it is the `web_fetch` tool definition:

```python
tools=[
    {
        "type": "web_fetch_20250910",
        "name": "web_fetch",
        "max_uses": 5,
        "citations": {"enabled": True},
    },
]
```